Pattern recognition over time is the stated reason for keeping a record of past catalysts, each archived with what actually happened. For events on the calendar, color signals the impact level: green means routine, yellow means moderate and red means high impact. The archiving rule and the three-color scheme both belong to `catalyst-calendar`, an equity-research skill that Anthropic publishes in the GitHub repository anthropics/financial-services.